**Setting up local dev for a Claude Managed Agents project in PHP. What's the cleanest way to construct the client?**

Give it no arguments at all:

```php
use Anthropic\Client;

$client = new Client();
```

This default form of the Anthropic PHP client resolves its credentials from the environment, so no key appears in your code, and it is the preferred form for local development. It can use the `ANTHROPIC_API_KEY` variable, the `ANTHROPIC_AUTH_TOKEN` variable, or a profile from `ant auth login`, the Anthropic CLI's login command. An `apiKey:` argument does exist, but it's reserved for situations where a specific key must be injected. Don't hardcode a key.